**Before and after: tightening the wording of an Agent Skill that calls MCP tools**

The draft below comes from the `SKILL.md` file of an Agent Skill that looks up table schemas and files issues through MCP (Model Context Protocol) servers.

```markdown
description: Helps with data stuff

Get the schema with bigquery_schema. If the layout looks off,
open a ticket with create_issue. Tasks should mention the table.
```

Here is the same material after editing:

```markdown
description: Retrieves BigQuery table schemas and creates GitHub issues for schema problems. Use when the user asks to check a table schema or report a schema problem.

1. Use the BigQuery:bigquery_schema tool to retrieve table schemas.
2. Compare each schema with what the user expects.
3. Use the GitHub:create_issue tool to create issues, naming the table.
```

**Description.** "Helps with data stuff" has no key terms and no trigger. The rewrite is specific, contains terms such as BigQuery, schema and GitHub, and covers both what the Skill does and when to use it.

**Tool names.** MCP tools are always written in fully qualified form, `ServerName:tool_name`. `BigQuery` and `GitHub` are the server names, while `bigquery_schema` and `create_issue` are tools inside those servers. With the prefix missing, Claude might fail to locate the tool and hit a "tool not found" error, particularly when several MCP servers are available.

**Terminology.** The draft drifts between "schema" and "layout", and among "ticket", "issue" and "task". The rewrite picks one word for each idea and keeps it throughout.

**Steps.** A loose paragraph became a numbered workflow with clear steps.

Two further checks apply as this Skill grows. Any examples added should be concrete rather than abstract, and time-sensitive information should be left out or confined to an "old patterns" section.